**Q: A newer Agent Sandbox controller is out. What should I check before putting it under our Claude Managed Agents sandboxes?**

The controller creates every sandbox pod in the Kubernetes cluster, so review a new version in three steps:

1. Compare its ClusterRoles and bindings with those of the version you run now.
2. Read its release notes for changes to `SandboxTemplate`, `SandboxClaim`, `Sandbox` and the network policy that the controller manages.
3. Upgrade a cluster that serves no sessions first. Run `preflight` there, the check that reads the stored template and dry-run-creates a sandbox, and then run one session.

On GKE, Google upgrades the add-on with the cluster, so step 3 is what you have there: run `preflight` after every cluster upgrade.